**`mcp__cowork__memory_list` and `mcp__cowork__memory_read` in `disabledBuiltinTools`**

These two tool names, when an administrator adds both to the `disabledBuiltinTools` setting of Claude Desktop on third-party (3P), keep project memory separate for every user:

```json
[
  "mcp__cowork__memory_list",
  "mcp__cowork__memory_read"
]
```

They end the default sharing of version 20.10192.0 or later, in which Claude reads notes across a project's boundary. The entries have a side effect: Claude can no longer read the user's memory in scheduled tasks outside a project.